**I thought OAuth traffic came entirely from the user's browser. So why would an IP filter on our auth server break sign-in to an MCP server behind a Claude Platform MCP tunnel?**

The browser handles only part of the flow, the `/authorize` request. Anthropic's back end makes its own calls to your authorization server: `/token`, `/register` and the discovery endpoints. When a source-IP allowlist blocks those calls, the OAuth flow fails.

You have two ways out. One is adding Anthropic's egress ranges to the allowlist. The other is routing the backend-to-backend OAuth calls through the tunnel while `/authorize` remains on your existing public hostname. MCP tunnels on Claude Platform are in research preview.